**Migration runbook: switching a coding harness from Claude Fable 5 to Claude Fable 5.1**

**Before the switch.** Leave the prompts alone. Prompts written for Claude Fable 5 should perform well on Claude Fable 5.1 as they are. Anthropic describes a handful of behavioral differences, covering Claude Fable 5.1 and Claude Mythos 5.1 together, and each fix is applied when its symptom shows up.

Inspect how the harness builds each request. Conversation history should be append-only, meaning that new turns are added at the end and earlier turns go back unchanged. If the harness edits earlier turns between requests, correct that now. The same correction applies when requests fail with `bound to a different conversation`.

Add handling for `stop_reason: "refusal"`. Claude Fable 5.1 runs safety classifiers, and an ordinary coding request can trip one as a false positive.

**At the switch.** Run at the default effort, `high`. Schedule tests of `low`, `medium`, `xhigh` and `max` on the team's evals, since results from a Claude Fable 5 sweep don't transfer: the same level name means a different amount of thinking.

**After the switch.** Read agent runs and act only on what appears.

| Seen in a Claude Fable 5.1 run | Action |
|---|---|
| A single tool call each turn | Batch independent calls |
| The turn ends early, or the model asks permission for work already requested | Have it finish the whole task |
| Unrequested fixes or extensions, or extra committed test files | Keep changes and tests to what the task asks for |
| A whole file rewritten for a small change | Prefer targeted edits |
| The lead agent idle while subagents run | Let the lead agent keep working |
| Missed detail in charts or dense images | Provide tools to crop and zoom |